`inferenceFoundryTenantId` is a Foundry key in the managed configuration of Claude Desktop on 3P (third-party), shown in the app as "Entra ID tenant ID". This string, available since version 1.9255.0, holds the directory (tenant) ID of the Entra ID app registration that has the Cognitive Services scope. It carries the "Consent required" label, so a value delivered by a bootstrap server applies by default only after the user approves it, unless machine-scoped device management set that server's address.